Ingrid manages the office of a small law practice and has spent a morning on a card that keeps being declined for a Claude purchase. She has already phoned the bank and still cannot pay.

Anthropic's support team is the next step once the standard troubleshooting is done. Before contacting them, Ingrid should confirm that she has tried each of these:

1. Checked that the billing address and the card's origin country are supported billing locations and match each other.
2. Matched the billing address to the one on file with the bank.
3. Completed 3D Secure (3DS) authentication, if the transaction required it.
4. Used an accepted payment method, such as a credit or debit card.
5. Confirmed sufficient funds for the total amount.
6. Retried later or with another payment method.
7. Asked the issuing bank about the decline.

If the payment still fails, she should contact Anthropic's support team for further assistance.